A museum's cataloguing tool shows a stepper while an agent processes collection records. The developer receives a notice that a new stage has begun, but it holds only an identifier and no readable label.

This is how phase events work for workflow runs in Claude Managed Agents (beta). A workflow run executes a program the agent wrote, and phases are its declared stages. A phase event names its phase by `workflow_run_phase_id`:

```json
{
  "type": "workflow_run.phase_started",
  "id": "sevt_01def...",
  "workflow_run_id": "wrun_01J8XkN5uT3vHpLqRfWdY2",
  "workflow_run_phase_id": "wrph_01Kd3a1f3",
  "processed_at": "2026-10-09T14:01:46Z"
}
```

To get the label, she stores the `phases` list from `workflow_run.created` and finds the entry whose `id` matches. The value is an `id` in `phases`, but the API doesn't guarantee that, so her lookup needs a fallback for a phase that isn't in the list.